Rosa maintains a legacy PHP site whose asset folders are a tangle of symbolic links left by earlier deploy scripts. She asks Claude Code to open one stylesheet, and the read is refused even though the file sits inside her project. It turns out two links on that path point at each other.

Claude Code is behaving as designed. When it can't determine where a path leads on disk, as happens when symlinks form a loop, its Read, Edit, and Write tools refuse the operation. Rosa has to repair the link on disk or give Claude a path that resolves.

A second check covers paths that do resolve. After the permission check approves a file, the tool that opens it confirms that the path still resolves to the location that was approved.